One YAML file drives the limit settings for three Claude organizations at a franchise gym-software vendor, and it has a single field for "the Opus group's ID."

A single field won't work, because the Rate Limits API's rate limit IDs differ among organizations. The `rate_limit_id` that a workspace update needs has to be looked up in each organization the tooling manages. Storing a model name in the file and resolving the ID at run time solves it. In the Python SDK, with `ANTHROPIC_API_KEY` holding that organization's Admin API key:

```python
import anthropic

client = anthropic.Anthropic()

for entry in client.organization.rate_limits.list(model="claude-opus-5-6"):
    print(entry.id)
```

The `model` parameter returns only the entry containing Claude Opus 5.6, and its `id` is the value to pass as `rate_limit_id` for workspaces in that organization. The tooling repeats the lookup with each organization's credentials. Setting workspace limits is not available on Claude Platform on AWS.